The file settings of Inference hooks, which control the beta file checks sent to an AI security server, aren't available to every Claude Enterprise organization. Organizations on a HIPAA-ready Enterprise plan, and a few other organization types, can't use them, and the settings don't show. These organizations also can't turn off **Check prompts and tool calls**. Moving to the HIPAA-ready plan removes an organization's existing file checks, and the settings page gives no notice of it.